Some jobs take a person hours, days, or even weeks from start to finish, and prior models found many of them too complex, lengthy, or ambiguous to take on. That class of end-to-end work is where Claude Fable 5 is especially effective. A team deciding how to trial the model should pick the toughest problems it has not yet solved, since that is what the teams with the strongest results do. Easy tests show only part of what Claude Fable 5 can do, although it does perform dependably on them.